**`:"session.error"` and `:"session.status_terminated"` in the Ruby SDK**

These two Claude Managed Agents (beta) session events call for opposite handling in a Ruby event loop. `:"session.error"` reports an error while work can stay open, so the loop logs `event.error&.message || "unknown"` and carries on reading the stream. `:"session.status_terminated"` is a signal to break out.

```ruby
# inside stream.each do |event|
case event.type
in :"session.error"
  puts "\n[Error: #{event.error&.message || "unknown"}]"
in :"session.status_terminated"
  break
else
  # ignore other event types
end
```